Removing a member's ability to share projects in a Claude Enterprise organization leaves existing shares as they were. The custom role capability involved, covering sharing with other users, groups, or the organization, is Share projects. For making a project available to everyone in the organization, custom roles also have the Public projects capability. Note that the new version of projects (beta) can't be shared.